**How does the Cookbook tool evaluation prompt keep final answers short, and what should the agent say if it's stuck?**

The evaluator prompt in the Claude Cookbook "Tool evaluation" notebook (Python, September 10, 2025) tells the agent to be concise, address what was asked directly, and always wrap the final answer in `<response>` tags. It then sets a rule per answer type. A numeric answer is just the number, an ID is just the ID, and a name or piece of text is the exact text requested. An agent that cannot solve the task is told to return this fixed value:

```
<response>NOT_FOUND</response>
```

The bare format matters because the notebook compares the extracted response with the expected answer by exact string match.